A developer-education lead at a regional bank has been asked to build a training program for engineers who work with an AI coding assistant. He needs to decide which abilities to teach and how to check whether people are acquiring them, so he looks for a talk by someone who has worked through those questions.

The Code with Claude session "The AI-native engineer: How Netflix moves engineers up the Claude Code maturity ladder" addresses both needs. Eric Wendelin presented it. Its description billed three topics: the proficiencies and skills in Netflix's maturity model, the infrastructure for measuring them, and what Netflix learned along the way. The maturity model is what Netflix uses, per the description, to scale Claude Code across 3,000+ developers.

For the training lead, the first topic bears on what to teach, the second on how to measure progress, and the third on lessons from Netflix's experience.